Before it overlays anything on the user's camera, the app in the Zoom plugin's camera mode quick start (Anthropic's knowledge-work-plugins repository) declares the Zoom Apps SDK capabilities it uses. These are `getRunningContext`, `runRenderingContext` and `closeRenderingContext`; the pairs `drawParticipant` and `clearParticipant`, `drawImage` and `clearImage`, `drawWebView` and `clearWebView`; and `postMessage`, `onMessage` and `onRenderedAppOpened`. That list goes, together with `version: '0.16'`, to `config()` on the `zoomSdk` object imported from `@zoom/appssdk`.

```javascript
import zoomSdk from '@zoom/appssdk';

const config = await zoomSdk.config({
  capabilities: [
    'getRunningContext', 'runRenderingContext', 'closeRenderingContext',
    'drawParticipant', 'clearParticipant', 'drawImage', 'clearImage',
    'drawWebView', 'clearWebView', 'postMessage', 'onMessage',
    'onRenderedAppOpened'
  ],
  version: '0.16'
});
```